**Are late results validated more loosely?**

*I figured the Claude Messages API checks only a call's first `tool_result` strictly, and that follow-up results for async tools are free-form. True?*

No. Most validation errors for tool results apply equally to late results, the ones you send after a call's first running result. A late result gets a 400 `invalid_request_error` if it has both `status` and `is_error`, or if its `status` isn't `"running"`, `"completed"` or `"failed"`. The same happens when it's marked failed and its `content` is empty or isn't all text, or when it holds a `tool_reference` block.

Late results also have errors of their own, including `each tool_use must have a single result`, `was sent after the call ended` and `` `tool_result` blocks must come before other content ``.